A travel-booking app treats a successfully started session as proof that its flight-search integration works. One morning the flight provider's server is down, sessions open normally, and the team's health check stays green.

That check rests on a wrong assumption about Claude Managed Agents (beta). Creating a session does not test whether the agent's Model Context Protocol (MCP) servers can be reached, and it does not validate their credentials. What it does check is each declared server's host against the environment's networking: under `limited` networking, a host that isn't allowed produces a 400 error. Creation also fails if the organization has turned off the MCP connector.

An unreachable server or a rejected credential leaves the session running and open to interaction. To detect those problems, the team should watch for the `session.error` event, which carries the affected server's `mcp_server_name` and a `retry_status`.